Two trial runs can show whether an eval's machinery works. A random or null baseline ought to land near chance, and when it does not fail, the grader is accepting too much. An oracle or known-good model ought to reach close to 100%, and a failure there means a fault in the harness or the grader. Asking whether both runs have been done is Claude's job under "Harness tested on known-good and known-bad", a check in the Phase 1 audit checklist of the eval-audit-and-sweep skill from Anthropic's "Picking the Right Model" workshop.